After the cosign check on a Claude Enterprise MCP tunnel release shows three `Verified` lines, one each for the chart and the two images, deployment can go ahead using exactly the digests that were checked. An organization that serves images from its own store takes one more step and copies the verified release there. For Docker Compose, `PROXY_IMAGE` and `TUNNEL_CLIENT_IMAGE` in `.env` then hold the addresses of the copies. This arrangement is the private registry option.